**Don't Transcripts last seven years like the rest of the Case bucket?**

*I assumed everything in our Enterprise Frontier Safeguards Case bucket sticks around for about seven years, so we can revisit the Transcripts of an old Safety Case whenever we like. Right?*

That holds for three of the four prefixes only. In Enterprise Frontier Safeguards (beta) on Amazon S3, Safety Case files in `review-cases/`, Safety Notices in `review-notices/` and your responses in `review-responses/` expire after 2,555 days by default, which is roughly 7 years. Transcripts, the readable copies of the messages under investigation, are stored in `transcripts/flagged/` and expire after up to 30 days. An old case file can therefore outlive its Transcripts by years. Copy any Transcript that you need for longer to other storage before it expires.